**Switching to hints-only without losing the cache**

When a graded exercise begins, a coding bootcamp's mentor agent on the Claude API must give hints instead of full solutions. The current code rewrites the system prompt at that moment. That edit invalidates the prompt cache, which depends on the start of the request (the prefix) matching earlier requests.

The better move is to leave the system prompt alone and append a system-role message to `messages[]`:

```
{"role": "system", ...}
```

The hints-only rule goes in that message. It arrives after the existing content, so the cached prefix stays intact, and no beta header is required.

One condition matters: this works only on models that support mid-conversation system messages. If the bootcamp's model lacks that support, the rule goes in a `<system-reminder>` text block in the user turn instead.